**The minimum scope a Zoom App needs**

When configuring a Zoom App in Zoom Marketplace for local development, a developer sets URLs on the Feature tab and then turns to the Scopes tab. One scope is marked as the minimum required in the Debugging Guide of the Zoom plugin's `zoom-apps-sdk` skill, found in Anthropic's knowledge-work-plugins repository. Its name is `zoomapp:inmeeting`.